# Design note: sequencing an end customer ZDR rollout on Amazon Bedrock

**Scope.** We serve Claude through Amazon Bedrock, and Anthropic has told us that our customers ("end customers") apply to it directly for zero data retention (ZDR) on Covered Models. This note records the order of work and the constraints behind it.

**Decision 1: talk to the account team before the terms.** Our admin holds off on accepting the Platform Zero Data Retention terms until we have contacted the account team. On a cloud platform, they might have to set up access beforehand.

**Decision 2: keep a Claude API organization.** User profiles identify end customers, and enrollment links let them apply. Both are created from an organization on the Claude API even though requests run on Amazon Bedrock. That organization must be set to **Customer use** in the Verification Portal and be without HIPAA readiness.

**Decision 3: review AWS accounts before linking.** Amazon Bedrock requires linked AWS accounts, and we can't undo a link ourselves, so we confirm the accounts first.

**Decision 4: get routing guidance.** ZDR can cover a whole AWS account, so we ask the account team how to send approved traffic.

**Decision 5: gate each move on status.** We retrieve each user profile by ID and move an end customer only when `programs.efs.features.data_retention_exemption.status` is `active`.

**If we add platforms.** Claude Models on Google Cloud (Google managed) would need linked Google Cloud projects, with the same inability to unlink them ourselves. For Microsoft Foundry, we would ask the account team to link our Foundry organization.